**CMEK and the unified Claude experience**

Customer-managed encryption keys (CMEK) affect when an organization gets the unified Claude experience, where chat and Claude Cowork share one conversation. With CMEK, the experience is off until an Owner or Primary Owner turns it on. On February 1, 2027, it turns on by default unless an Owner or Primary Owner selects **Keep disabled** in **Organization settings > Capabilities** before then. That date doesn't apply to organizations that also use a HIPAA-ready configuration or zero data retention (ZDR), and ZDR organizations can't have the experience enabled.